**What does a working Kubernetes Deployment for the Claude Code self-hosted Agent Proxy look like? One pod or many?**

The example Deployment, saved as `agent-proxy-deployment.yaml`, runs a single replica in the `agent-proxy` namespace with the `Recreate` strategy and a 30-second termination grace period. It pins the image by digest. A `nodeSelector` and a `NoSchedule` toleration place the pod on a node pool that runs only the proxy. The relevant parts are:

```yaml
spec:
  replicas: 1
  strategy:
    type: Recreate
  template:
    spec:
      terminationGracePeriodSeconds: 30
      nodeSelector:
        <pool-label>: <pool-name>
      tolerations:
        - key: <pool-taint-key>
          operator: Exists
          effect: NoSchedule
      containers:
        - name: agent-proxy
          image: <your-registry>/agent-proxy@sha256:<digest>
```

Replace the pool placeholders with that pool's label and taint, and take the `sha256:` digest from the last line of the `docker push` output. The image must contain Claude Code v2.1.352 or later.